One line per firing, with a timestamp followed by either the created session's ID or the reason creation was rejected, is enough to review how a scheduled agent has been doing. In the Claude Managed Agents beta, each trigger attempt leaves a record called a deployment run, and the Python SDK iterates over them with `client.beta.deployment_runs.list`, filtered by deployment ID:

```python
runs = client.beta.deployment_runs.list(deployment_id=deployment.id)
for run in runs:
    print(run.created_at, run.session_id or run.error.type)
```